**The `descriptive` and `not_applicable` statuses**

In the security posture response of Claude's Compliance API (`GET /v1/compliance/organizations/{organization_id}/security_posture`), `descriptive` and `not_applicable` are two values of a control's `status`, the field that explains its rating. `descriptive` means that the control is reported for information only. `not_applicable` means that the control does not apply to the organization. While a control has either status, its `attestation` field is null.